If no settings level chooses a model for a Claude Tag Slack channel, Claude falls back to the product's default model. Otherwise the choice comes from whichever level that sets one is nearest, and it can be written as the name of a model line or as a model identifier. Anthropic's public beta Terraform provider reports this value through `anthropic_beta_claude_tag_slack_channel`, in the attribute `settings.model`.

```hcl
locals {
  channel_model = data.anthropic_beta_claude_tag_slack_channel.example.settings.model
}
```